**My team has started making little internal tools with Claude. I assume the Netlify Enterprise offering on the Claude Marketplace is only meant for customer-facing products, so it isn't for us?**

That assumption is mistaken. The Netlify Enterprise listing on the Claude Marketplace addresses teams that build what they need with Claude, and it names the range as running "from internal team tools to customer apps." Those apps are then deployed to Netlify. The listing calls Netlify a flexible platform that an organization can oversee, and it says that the platform has everything teams need to build, iterate on and deploy apps. By its account, a team can go from prototype to production and beyond in one place.